Stage is the second step in the sequence of Anthropic's launch-your-agent skill for Claude Code. It validates the payloads for the planned Claude Managed Agents objects, writes the resumable launch sequence and `LAUNCH.md`, and runs a check of `ant`/curl. None of this needs the API key. The brief, the design summary approved earlier, has already told the founder which credentials to get and where, so the founder is fetching the API key and any connector token or webhook in parallel.